**Q: I'm new to banking decks. On a financial summary slide, the "A" and "E" after a fiscal year mean actual and estimate, right?**

A: Yes. In the content mapping reference of the pitch-deck skill (Pitch Agent plugin, anthropics/financial-services repository), A marks historical data, the actuals, and E marks projected data, the estimates. Its formatting principle for financial summary slides is to distinguish the two clearly. The example column headers it gives are:

```
Metric | FY[Year-2] | FY[Year-1] | FY[Year]A | FY[Year+1]E | FY[Year+2]E
```

The A suffix appears on the `FY[Year]A` column, and the two following years carry E. One verification question for the slide asks whether historical and projected periods are clearly labeled.